Ngozi runs the front desk of a small veterinary clinic and has been asked to set up an automated phone agent that talks with pet owners. She does most of her work in Claude and would rather create the agent, try it out and keep it up to date from there.

The Claude marketplace lists a plugin for this, called Vapi, at claude.com/marketplace/plugins/vapi. Its stated purpose is to "Build, test, and manage Vapi voice AI agents from Claude." A voice AI agent is an AI system that talks with people by voice. The three verbs in that description match Ngozi's three jobs: making the agent, checking it, and looking after it afterward. The plugin pairs the Vapi connector with a set of skills, and Claude is the place she would work from for all three.